**Why a key listing stops at 20, and how to get more**

Twenty items per page is what the Claude API returns when an organization's API keys are listed with no page size specified. The page can be made as small as `1` item or as large as `1000` items. On List API Keys (`GET /v1/organizations/api_keys`, beta), the query parameter that changes the page size is `limit`.

```bash
curl "https://api.anthropic.com/v1/organizations/api_keys?limit=1000" \
    -H 'anthropic-version: 2026-10-21' \
    -H "Authorization: Bearer $ANTHROPIC_API_KEY"
```